Connector usage figures pulled for a recent day can shift by a few percent when they are pulled again a few days later, and asking for a day that is too recent produces an error stating the latest day available. The usual delay is one day, though it varies by query. Both effects are expected behavior of the Claude API's beta Get Connector Usage endpoint (`GET /v1/organizations/analytics/connectors`), which Claude Enterprise organizations call with a `read:analytics` key.